Role-based access governs the Files API, which is in preview on self-hosted Claude Managed Agents servers. There are two levels of reach:

| Caller | Files within reach |
|---|---|
| Administrators, and the server API key | Every file |
| People with the `developer` or `user` role | Their own uploads, plus the files of sessions that they can read |

A deployment that uses its own authorization service also needs rules there for the `file:` actions, such as `file:get` and `file:attach`.